**Is matching `PutObject` enough for Safety Case alerts?**

*Building an EventBridge rule for our Enterprise Frontier Safeguards bucket on S3. I'm matching `PutObject` and treating every hit as a new case.*

Two fixes. First, match both `PutObject` and `CompleteMultipartUpload` in the Amazon EventBridge rule, with AWS CloudTrail data events turned on for `review-cases/` and `review-notices/`. This approach alerts you on Safety Case and Safety Notice files without changing the Case bucket.

Second, a hit doesn't always mean a new case. Anthropic can overwrite a Safety Case file, for example when the case closes, so the rule can match one file more than once. Open the file and read `status`, whose `type` is `open` or `closed`. Enterprise Frontier Safeguards is in beta.